Independent developers and early-stage founders were the sole intended audience for a second Anthropic event that was scheduled to take place in Tokyo on 11 June 2026. Attendees were promised three kinds of content: stories from founders, deep-dives from builders, and laptops-open workshops from the Applied AI team at Anthropic. The event was named Code with Claude: Extended Tokyo.